**Limited network access for developers under the unified HIPAA configuration**

**Limited** is the level a developer selects in a personal Claude Code cloud environment once an Owner has allowed domains under **Allow network egress**, with the unified HIPAA configuration applied. The **Network access** selector in the environment's dialog stays active, so the developer picks **Limited**, saves, and starts a new session. **Full** can't be saved. The host of a network secret also remains unreachable until an Owner allows it.